An agency that builds interactive fiction games gives each title its own Claude API organization, all under one account. The first organization has an arrangement with Anthropic under which prompts and replies aren't stored. A developer setting up the fourth title copies that statement into the project README, expecting the account to pass the arrangement down.

It isn't inherited. Zero data retention (ZDR) prevents prompts and responses from being stored at rest after the API response is returned, except where needed to comply with law or combat misuse, and it is enabled per organization. ZDR does not automatically apply to new organizations created under the same account.

The agency's setup checklist needs one more step: ask the Anthropic account team to enable ZDR for each new organization. Before keeping that README line, the developer can check the contract terms or have the account representative confirm that the new organization is covered.